**Python 3.11 and MCP SDK 2.4.0 as minimum versions**

Two version numbers are worth checking before writing the Model Context Protocol (MCP) example weather server in Python: 3.11 for the interpreter and 2.4.0 for the Python MCP SDK. Both are minimums, so higher versions qualify, while an older interpreter or an SDK release below 2.4.0 does not meet the requirement. These thresholds belong to the Python track of "Build an MCP server", the tutorial in the 2026-07-28 version of the MCP docs.